A backend engineer is browsing the Claude marketplace because he has to produce the screens for an internal dashboard, and visual layout is not his strength. He comes across an entry he has never heard of and wonders what kind of product it connects to and whether it suits interface work.

The entry is Magic Patterns, and its Claude marketplace listing describes it in one sentence: "Magic Patterns is an AI agent specialized in frontend design." Frontend design is the design of the part of an application that users see and interact with, which is the area his dashboard screens fall into.

That description is the listing's own claim about the product. The page at claude.com/marketplace/plugins/magic-patterns adds that the plugin lets users discuss and iterate on Magic Patterns designs directly from Claude, and it carries an "Add to Claude" link.